Files, artifacts, and skills each surface in a particular spot within session transcripts from Anthropic's Compliance API. File names and text file contents appear through tool-call inputs and outputs, subject to truncation at 10,000 bytes by default. Generated artifact content sits inside tool-call inputs. Skill content appears in remote (cloud) transcripts. In local transcripts, from users' machines, skill content appears when the client sends it as message content, and it is not distinguished from other user text.